**When the company has switched reports off**

An IT administrator, Farah, gets a ticket from an engineer whose Claude Code bug report failed with:

```text
Couldn't send feedback: Feedback has not been enabled for your organization.
```

The engineer adds that `/feedback` now says it's disabled by the organization's policy, and asks whether his laptop is broken.

Farah can rule out the laptop. When a sentence about the organization follows the colon in `Couldn't send feedback`, the organization refuses feedback. Another example of such a sentence is `Feedback collection is not available for organizations with custom data retention policies.` After a refusal, `/feedback` can answer for seven days that it's disabled by the organization's policy, which explains the second symptom. The full message suggests reporting bugs at https://github.com/anthropics/claude-code/issues and warns that issues are public, so anything confidential must be left out.